**Q: How do I find out which of our Slack workspaces are set up for Claude Tag, or check just one of them?**

Use List Slack Workspaces in the Claude Tag beta API, `GET /v1/organizations/claude_tag/slack_workspaces`. It returns the set-up Slack workspaces that the organization owns, sorted by `created_at` from newest to oldest. To check a single workspace, pass its Slack identifier as `slack_workspace_id`. The response's `data` then holds that workspace, or is empty when the workspace is not set up. Slack Enterprise Grid is the special case: a workspace of a Grid that the organization has connected returns 404 until it is set up.